Four levels express the overall risk of an assessed AI system: Low (🟢), Medium (🟡), High (🟠) and Very high (🔴). The rating comes directly after two sentences that state what the AI does and whether deployment is okay. Together, the two sentences and the rating form the executive summary of the default AI impact assessment template in aia-generation, a skill from the ai-governance-legal plugin in the anthropics/claude-for-legal repository.